The `type` and `skill_id` fields identify each entry in the `skills` array of an agent in Claude Managed Agents (beta). `type` is `anthropic` for pre-built skills or `custom` for workspace-authored ones. `skill_id` (Java: `skillId`; PHP: `skillID`; C#, Go: `SkillID`) holds a short name such as `xlsx` for an Anthropic skill, or the `skill_*` ID returned at creation for a custom skill. In Python:

```python
skills=[
    {"type": "anthropic", "skill_id": "xlsx"},
    {"type": "custom", "skill_id": "skill_01AbCdEfGhIjKlMnOpQrStUv"},
]
```